A baseline of 1280x720, with every screenshot downscaled in advance to fit the API limits, is the first thing to try when a Claude 4.6 family or Opus 4.7 computer use agent clicks badly everywhere. When 720p loses too much detail, `compute_max_api_fit` gives the largest resolution that fits the limits at the original aspect ratio. Oversized screenshots, extreme compression of 4K+ captures and resolutions too low for critical detail are the likely causes, according to Anthropic's "Best practices for computer and browser use with Claude" (May 13, 2026).

```python
import math

# 1568 for 4.6 family, 2576 for Opus 4.7
MAX_LONG_EDGE = 1568

# 1.15MP for 4.6 family, 3.75MP for Opus 4.7
MAX_PIXELS = 1_150_000

def compute_max_api_fit(native_w: int, native_h: int) -> tuple[int, int]:
    """Compute the largest resolution that fits API limits while preserving aspect ratio."""
    aspect = native_w / native_h
    h_from_pixels = math.sqrt(MAX_PIXELS / aspect)
    w_from_pixels = h_from_pixels * aspect

    if native_w >= native_h:
        w = min(w_from_pixels, MAX_LONG_EDGE)
        h = w / aspect
    else:
        h = min(h_from_pixels, MAX_LONG_EDGE)
        w = h * aspect

    w = min(w, native_w)
    h = min(h, native_h)
    return int(w), int(h)
```